SPIRE Agent's `api fetch jwt` subcommand, piped through two `jq` filters, prints the claims of a JWT-SVID, the signed token a SPIFFE workload presents to Anthropic. Run it ahead of any Anthropic SDK integration and compare the output with what the Workload Identity Federation rule expects.

```bash
spire-agent api fetch jwt \
  -audience https://api.anthropic.com \
  -socketPath /run/spire/sockets/agent.sock \
  -output json \
 | jq -r '.[0].svids[0].svid' \
 | jq -rR 'split(".")[1] | gsub("-";"+") | gsub("_";"/") | @base64d | fromjson'
```

On a SPIFFE implementation other than SPIRE, use its own CLI or Workload API client for the fetch, then apply the same decoding to the payload.